The `container` field, which identifies the Claude API code execution sandbox, can be absent from a later response in a manual loop. Its absence is no reason to forget the sandbox: keep the ID you already have and go on sending it as `container`. This Python snippet updates the stored value only when a response supplies one:

```python
if response.container:
    container_id = response.container.id
```

Dropping the ID would put a turn resumed after `pause_turn` in a new container, without the files written before the pause.